Updating the plugin does not erase a team's practice profile, the configuration built from a setup interview and from seed documents such as the privacy policy. That profile lives at `~/.claude/plugins/config/claude-for-legal/privacy-legal/CLAUDE.md`, which persists across updates. The skill that produces this CLAUDE.md is `cold-start-interview`, one of the skills in the Claude for Legal `privacy-legal` plugin from Anthropic's anthropics/claude-for-legal repository.